**Resuming a paused turn on a message thread**

Suppose a conversation runs on a message thread, the Claude API beta feature that holds a conversation on the server, and a response comes back as `pause_turn`. To pick that response up again through the SDK thread helper, you don't write a new message. You call the helper's sending method and give it no messages, and the helper resumes the paused response. Ruby developers call `send_message()`, Go and C# developers call `Send()`, and in the other SDK languages the method is `send()`.